**Q: I'm new to agents and nervous about letting one decide fraud cases alone. Can a Claude Managed Agent stop and ask a person before a risky decision, or do I have to invent that mechanism?**

The pause is built in. Claude Managed Agents has a native `requires_action` gate, which holds the agent for a human. The MongoDB Atlas fraud-review recipe in the Claude Cookbook uses it as its human-in-the-loop step: the agent reasons over what MongoDB retrieves, pauses for a person when a call is risky, and writes its verdict back to the database. The Python notebook shows the custom-tool handlers and the `requires_action` gate loop inline. If the custom-tool gate is unfamiliar, the notebook `CMA_gate_human_in_the_loop.ipynb` teaches the round-trip.